Dr. Sean Otto, Senior Director of Data Science and Analytics at the energy company AES, described the move to renewables as a multiplication of assets. In Anthropic's case study on AES's use of Claude, he said: "With traditional power plants, you might have one large turbine generating a gigawatt of power. But with wind energy, each turbine only generates 1.5 megawatts, so you need 75 to match that output. Instead of maintaining one piece of equipment, we're now managing 75 separate assets."